Mei writes a kiosk app for a garden centre, and the Model Context Protocol (MCP) server it uses speaks only version `2025-11-25`. Every sample she finds announces interactive-screen support per request, which is the style of `2026-07-28` and later.

On `2025-11-25` and earlier, extensions (optional protocol additions) are negotiated in the `initialize` handshake. Her client advertises them in `params.capabilities.extensions` of the `initialize` request:

```json
"capabilities": {
  "elicitation": {},
  "extensions": {
    "io.modelcontextprotocol/ui": {
      "mimeTypes": ["text/html;profile=mcp-app"]
    }
  }
}
```

The server answers in `result.capabilities.extensions` of the `initialize` response:

```json
"capabilities": {
  "tools": {},
  "extensions": {
    "io.modelcontextprotocol/ui": {}
  }
}
```

Identifiers and settings objects follow the same rules as in later versions, so the empty object means no settings. Because the `extensions` field is not in the published schemas for these versions, Mei should check that her SDK can send and receive it.